**Why does Claude Desktop ask my IdP for `offline_access`? I never configured that scope.**

The app adds it on its own. When Claude Desktop on 3P performs Workforce Identity sign-in to Google Cloud's Agent Platform (formerly Vertex AI), it requests `offline_access` so that your identity provider (IdP) hands back a refresh token. That refresh token lets the app renew the session silently, without sending the user through another sign-in. You don't need to add the scope yourself. If your IdP rejects the scope on this client, the `omitOfflineAccess` field of `inferenceVertexWorkforceOidc` can be set to `true`, but then silent renewal isn't possible and users are prompted to sign in again whenever the IdP's ID token expires, typically about once an hour.